Once a trial's NCT identifier is known, Claude can pull up that study in depth: who may and may not take part, how it is designed, which primary and secondary endpoints it measures and over what timeframes, every location with its contact information, who sponsors it, how many participants it aims to enroll, and links to published results. This protocol lookup for a specific trial is performed by `get_trial_details`, one of the tools in Claude's ClinicalTrials.gov connector.